The `sql-queries` skill in the data plugin of Anthropic's knowledge-work-plugins repository computes running totals and moving averages with window functions ordered by `date_col`. The two differ in their frame, the `ROWS BETWEEN` clause that sets which rows are included. The running total starts at `UNBOUNDED PRECEDING`, and the 7-day moving average starts at `6 PRECEDING`. Both end at `CURRENT ROW`.

```sql
SUM(revenue) OVER (ORDER BY date_col ROWS BETWEEN UNBOUNDED PRECEDING AND CURRENT ROW) as running_total
AVG(revenue) OVER (ORDER BY date_col ROWS BETWEEN 6 PRECEDING AND CURRENT ROW) as moving_avg_7d
```